Same cost, lower accuracy: that was the outcome on Anthropic's cookbook workload when the manual was put behind a tool, compared with the configuration using explicit cache breakpoints. Material taken out of a Claude API prompt prefix may still have to be fetched, and those discovery turns can offset the reduction in prefix size. An eval is the way to learn whether a given deferral helps. The technique under test is progressive disclosure of input tokens.